**Keeping side work out of the main Claude Code session**

Some tasks do not need your full conversation history, and running them in the main session would bloat it. Claude Code handles this by handing the task to a subagent, a worker with its own separate context that sends a summary back. Because the context is isolated, the work done there stays out of your main session's context. A fork differs in what it starts with: for a fork, Claude Code loads the parent's conversation so far, system prompt, and tools instead of the usual fresh subagent context.